Over the summer break, a university library wants abstracts written for 40,000 old theses. The developer has weeks to finish and needs to compare recent Claude models on price.

With no urgency, the Batch API is the match: asynchronous processing at 50 percent off input and output tokens. Batch prices per MTok (million tokens) are:

| Models | Input | Output |
| --- | --- | --- |
| Claude Fable 5.2, Mythos 5.2 | $4 | $20 |
| Claude Opus 5.6, Opus 5.5 | $2 | $10 |
| Claude Sonnet 5.6, Sonnet 5.5, Sonnet 5 | $1 | $5 |

A job with 100 MTok of input and 10 MTok of output costs $600, $300 or $150 respectively. Claude Mythos 5.2 has limited availability. Only organizations verified through one of Anthropic's verification programs, such as the Cyber Verification Program, can use it, and access is requested by applying to the program that covers the use case.